"Study Participation Data" is the collective term that the Supplemental Anthropic Interviewer Privacy Policy uses for what Anthropic collects from people who take part in its research studies, surveys, or interviews. It covers four things: the responses the participant provides, any associated survey or study metadata, associated account data, and metadata about the participation, such as timestamps and session identifiers.